Missing fiat prices (MISSING_FIAT issues) and incorrect OTC prices in TRES Finance can both be repaired by overriding an asset's fiat unit price over a range of dates. That change may reach many sub-transactions at once. For this reason the tres-cost-basis skill in the TRES Finance plugin for Claude Code instructs Claude to get the user's confirmation of the parameters every time before anything is written. The GraphQL mutation that performs the override is `bulkFiatEdit`.

```graphql
bulkFiatEdit(
  assetClassId: $assetClassId,
  currency: $currency,
  startDate: $startDate,
  endDate: $endDate,
  unitPrice: $unitPrice,
  updateExistingFiat: $updateExistingFiat
) {
  success
  message
}
```